A QA engineer, Oyelaran, wants to message Claude's running cloud task from his terminal. He has the task's web address in his notes and has started trimming it by hand, unsure which piece the command expects.

The trimming is unnecessary. In Claude Code, the `<session-id>` given to `claude -p --cloud` can take either of two forms. One is the bare ID, such as `session_...` or `cse_...`. The other is the session's `claude.ai/code/<id>` URL, and both the scheme and the query string are optional.

```bash
claude -p "Rerun the tests" --cloud session_01HJKLMNOPQRSTUVWXYZ
claude -p "Rerun the tests" --cloud claude.ai/code/session_01HJKLMNOPQRSTUVWXYZ
```

If he has neither at hand, he can go to claude.ai/code, hover over the cloud session in the sidebar, open its **⋯** menu, and choose **Copy > Session ID**.